**Q: I assume I have to add `source` to my metadata so Claude can tell which channel an event came from. Is that right?**

No, you don't need to. In Claude Code channels (MCP servers that push events into a session, in research preview), the `source` attribute of the `<channel>` tag is filled in automatically from your server's configured name. Your `meta` param only needs the extra context.

Take a server named `your-channel` that sends a `notifications/claude/channel` event with `meta: { severity: 'high', run_id: '1234' }` and a build failure message as `content`. Claude's context receives:

```text
<channel source="your-channel" severity="high" run_id="1234">
build failed on main: https://ci.example.com/run/1234
</channel>
```

The `severity` and `run_id` attributes came from `meta`, the body came from `content`, and `source` came from the server name.